While reviewing an inherited script, Oluwaseun notices that the reply to a Claude project removal seems to state the project's identifier twice, under two different names. The script reads the shorter name, and he is unsure whether the two could ever differ or which of them to rely on.

The script calls the Delete project endpoint of Anthropic's Compliance API, `DELETE /v1/compliance/apps/projects/{project_id}`, whose response includes both fields:

```json
{
  "id": "id",
  "claude_project_id": "claude_project_id",
  "type": "claude_project_deleted"
}
```

The `id` field is deprecated, and `claude_project_id` is the one to use in its place. The two always carry the same value, which is the ID of the Claude project that was deleted. Oluwaseun can therefore switch the script from `id` to `claude_project_id` without changing any of the data that it records.